**Q: I'm cataloging the API paths our service calls. Which endpoints does the data handling status for Managed Agents outcomes cover? Just sessions?**

Sessions are one of three. For outcomes, the beta Claude Managed Agents feature in which an agent iterates toward a result graded against a rubric, the data handling status applies to these endpoints:

* `/v1/agents`
* `/v1/sessions`
* `/v1/environments`

The status itself has two parts. Outcomes are not eligible for HIPAA, which holds for all Managed Agents sub-features. They are also not eligible for zero data retention (ZDR), with the exception of self-hosted Managed Agents under Legacy ZDR. Record the agents and environments paths in your catalog with the same status as the sessions path.